**What changes in practice when I flip `confirm_routing` in the Commercial Counsel plugin? I'd like fewer prompts, but I don't want to lose sight of how a contract was classified.**

You keep that visibility either way. With `confirm_routing` set to `true` in the plugin's CLAUDE.md, the `/commercial-legal:review` skill from Anthropic's claude-for-legal repository tells Claude to state the agreement type, list each identified document with how it will be handled, and ask "Sound right? (yes / no — or tell me what I got wrong)". Claude is to wait for your confirmation, and if you correct the routing, apply your instruction and proceed. With `false`, the instruction is to proceed silently and log the routing decision at the top of the review memo so you can see what was applied.